A single-threaded Claude Managed Agents agent has no multiagent orchestration configuration, and Terraform shows a null in its place. Where the configuration exists, it is described by the nested attributes `coordinator` and `multiagent_20261001`. Both sit under the `multiagent` attribute, which the Anthropic provider returns from its `anthropic_beta_agent` data source.

```hcl
output "is_single_threaded" {
  value = data.anthropic_beta_agent.lookup.multiagent == null
}
```